**Where the KMS ARN goes when registering an external key**

With an `arn:aws:kms:...` value in hand, the ARN is not passed as a top-level argument. It is nested in a dictionary, `provider_config={"type": "aws", "kms_arn": "arn:aws:kms:..."}`. Two more arguments accompany it, a label such as `display_name="prod-key"` and `geo="us"`. The Python method that receives them is `client.beta.organization.external_keys.create`, the first step of customer-managed encryption key (CMEK) setup in the Claude Admin API, ahead of validating and attaching the key. Organizations on Claude Platform on AWS use a different client for this.